**Q: Sometimes the thinking-mismatch diagnosis header has a pattern and path, sometimes almost nothing, and through our cloud provider it never shows. Why the inconsistency?**

The `anthropic-thinking-prefix-mismatch` header, which can accompany a preserved-thinking break on Claude models such as Claude Fable 5.2, gives detail (kind, pattern, changed path) only for thinking blocks your own organization created. For other blocks it carries only the bare fact. A partner cloud's proxy is also not guaranteed to forward it. Read a missing header as "no diagnosis", never as "no break". Since the header is unpublished and may change or stop without notice, find breaks by diffing consecutive requests and checking `input_transformations` under the `thinking-binding-controls-2026-08-01` beta header.